**A quick look versus an automated check on a batch**

An engineer who only wants to glance at a running Claude Message Batch can visit https://platform.claude.com/workspaces/default/messages/batches in the Console. A dashboard or script needs an API call instead. That call returns the batch with its stage in `processing_status` and, in `request_counts`, a tally of the requests still processing plus a count for each result type. The Message Batches API provides it as the retrieval endpoint, `messages/batches/retrieve`.